**What is the MCPJam listing in the Claude marketplace for?**

MCPJam's listing offers a connector that links Claude to your MCPJam projects so that you can test and improve your MCP servers. It sums up its purpose in one line: "Test MCP servers, manage evaluation suites, and investigate test results from Claude." In other words, the testing work is organized in MCPJam projects, and Claude becomes the place from which you direct it, whether that means checking a server, organizing the suites of evaluations that run against it, or reading through what those tests produced. The marketplace page has an "Add to Claude" button for adding the connector.